**Making sense of the numbers beside each result**

Mireille teaches a weekend coding group and runs the Python BM25 example from the Claude Academy course "Building with the Claude API". A learner sees 0.94 next to the last result and assumes that the biggest number must be the best match.

The numbers are distances, and the example's output shows how they line up. BM25 is a lexical search algorithm that favors rare, exact terms. The call was:

```python
results = store.search("What happened with INC-2023-Q4-011?", 3)
```

It listed Software Engineering at about 0.27, Cybersecurity Analysis at 0.33, and Methodology at 0.94. The first two sections both contain the incident ID, and BM25 ranked them ahead of Methodology. In this output, then, the prioritized sections carried the smaller distances. The course presents this as a much better result than semantic search alone gave for the incident lookup.